**Which topics is the MCP Agents Interest Group working on, and are there deadlines?**

The charter of the Model Context Protocol (MCP) Agents Interest Group lists two discussion topics. The first is the Agents Extension evaluation and recommendation, whose champion is marked TBD. The second is a two-level agent definition proof of concept, championed by @LucaButBoring and @madhaviai on GitHub. Both items have the status In Progress, and neither has a target date listed. The @LucaButBoring handle belongs to Luca Chang of Amazon Web Services, who is also the group's facilitator.